Conference organisers use an agenda builder in two ways: a live editor where Claude's text appears as it is written, and an export that waits for the whole reply. Long agendas get cut short in both, and the lead developer hopes one mechanism can serve the two paths.

Resumable Messages does. A request that enables it can pause whether or not it streams. Enabling it also means that every response carries `stop_details`, so both paths have the same field to inspect when a reply stops.

The feature is in beta, with the beta header `resumption-2026-10-08`. As a beta feature, it is provided under the company's agreement with Anthropic, such as the Commercial Terms of Service, together with the Beta Services section of the Service Specific Terms.